A script that works with Claude Code conversations needs something it can parse: a JSON result, a path to a transcript file, or a live stream of events. What starts the script decides the interface. A single run uses `claude -p` with JSON output, a follow-up to a stored session uses `claude -p --resume`, a session event calls for the `transcript_path` input of hooks and status line commands, and a TypeScript or Python app uses the Agent SDK. When the reader is a person, the rendered transcript from `/export` fits instead.